**Q: A coworker told me to export my Claude Desktop data before I get my new computer, so I went into Settings and found Import and export, but there's simply no Export button. Am I in the wrong place?**

You're on the right page. In Claude Desktop connected to Claude for Government, a missing **Export** button calls for two steps, in order. Update Claude Desktop first and look again. If the button still isn't there, ask your administrator.

The administrator matters because moving your data to a new computer, by exporting a zip file on one machine and importing it on another, is an optional feature that an administrator can turn on. It works only where your organization allows it.